Tomás is a student on Claude's Free plan. He already hooked Claude up to a friend's recipe server using its web address, and now he wants to add a second unlisted server for his reading list. He wonders whether he has to pay to do this kind of thing at all.

Adding a custom connector, meaning a remote Model Context Protocol (MCP) server added by its URL, works on the Free, Pro, Max, Ultra, Team, and Enterprise plans. So his first connection was allowed without paying. The limit he is running into is specific to Free: that plan allows only one custom connector. His recipe server already fills that slot, so a second one by URL isn't available while he stays on Free with the first in place.